**MCP tunnels compared with self-hosting in Claude Managed Agents**

MCP tunnels govern how Anthropic reaches MCP servers located in your network. Self-hosted sandboxes, a beta feature of Claude Managed Agents, govern something else: the place where the agent's code runs. Neither feature depends on the other, so each can be adopted separately. Combine them when both execution and tool access should stay inside your boundary.